**I'm putting the `ant` worker under a process supervisor. Can the ID and key live in the environment instead of the command line, and how does it react to a stop signal?**

Yes to the first part. `ant beta:worker poll`, the CLI worker for self-hosted Claude Managed Agents environments, lets its flags fall back to env vars: `ANTHROPIC_ENVIRONMENT_ID` for the environment and `ANTHROPIC_ENVIRONMENT_KEY` for the key. With both set, the supervisor's command can be short:

```sh
ant beta:worker poll --workdir /workspace
```

Should someone add `--environment-key` later, that value overrides the env var.

As for stopping, SIGTERM and SIGINT get the same treatment. The worker drains the work that it has in flight and then exits cleanly, so the exit follows the drain.